# Worked example: from a refused default to a saved model in Claude Code

Dana works in an organization whose administrator limits models through managed settings. Her `~/.claude/settings.json` is a link to a file that another tool generates on a filesystem that refuses writes.

**Step 1.** She types `/model default`, and Claude Code answers "Can't switch to the default model". After the colon she reads `your organization's managed settings block it (claude-opus-4-6) in "deniedModels"`. A managed deny list covers the model the Default option resolves to. She can ask the administrator to update `deniedModels` or `availableModels`, or choose an allowed model by name.

Had the text been `your organization allows only the models listed in "availableModels"`, the cause would have been an allowlist: `availableModels` with `availableModelsMatch` set to `"exact"`, leaving out the model behind Default. Her options would be the same, an allowed model by name or a request to update that setting.

**Step 2.** She runs `/model`, selects Fable 5.1, which her organization allows, and presses `Enter`.

```text
Set model to Fable 5.1 for this session only · couldn't save it as your default: ~/.claude/settings.json can't be written (EROFS)
```

The session is now on Fable 5.1, but the default wasn't stored. The code in parentheses comes from the operating system, and `EROFS` fits her setup, since it also applies when the linked-to file is the one on the unwritable filesystem.

**Step 3.** Making the file writable and switching again is the usual fix. Because a tool generates Dana's file, she sets the `model` key in that tool instead.

**On an older release.** Before v2.1.265, step 2 would have told her the model was `saved as your default for new sessions` despite the failed write.